Searching biomedical literature from within Claude calls for access to citations and, in some cases, to complete article text. PubMed holds biomedical citations, and PubMed Central keeps a full-text archive. One connector in the Claude marketplace opens both of these to Claude. It is named PubMed, and its page is at claude.com/marketplace/plugins/pubmed-connector.